**Smallest prompt Claude Opus 5 will cache, and what a hit costs?**

The minimum cacheable prompt length on Claude Opus 5 is 512 tokens, so prompt caching works only for prompts of that size or larger. A 400-token prompt falls short, and a 600-token prompt qualifies.

A hit, formally called a cache read, is billed at 10% of Claude Opus 5's base input price. With input at $5 per million tokens, that comes to $0.50 per million tokens read from the cache. The 10% figure is the rate for Claude Opus 5 and does not hold for every Claude model: Claude Opus 5.6, for example, bills cache reads at 5% of its base input price.